**Sending only the newest message to Claude**

A Claude API client can upload a conversation once and afterwards send one new message per call, leaving out the system prompt, tools, and earlier turns. The opening call gains nothing, as it must carry the complete system prompt and history; the reduction starts with the second call. Each follow-up points back to the last response by its ID. This is how message threads work, a beta feature (`message-threads-2026-08-12`) driven by the request's `thread` field. A Python sketch, where `previous` is the last response:

```python
if previous is None:
    request = {"system": system, "messages": history, "thread": {"type": "create"}}
else:
    request = {"messages": history[-1:],
               "thread": {"type": "continue", "previous_message_id": previous.id}}
```